**Reporting on a long-running MCP request**

When a request takes a long time, the Model Context Protocol (MCP), version 2026-07-28, provides a way to tell the receiver how far the work has come. The update is sent out of band as a JSON-RPC notification, a message that expects no response. It uses the method `notifications/progress` and must include params of type `ProgressNotificationParams`. The schema calls this message `ProgressNotification`.

```json
{
  "jsonrpc": "2.0",
  "method": "notifications/progress",
  "params": {
    "progressToken": "oivaizmir",
    "progress": 50
  }
}
```